**Decision guide: which workspace should carry this traffic?**

A company offering Enterprise Frontier Safeguards (EFS) to its customers on Claude Platform has to decide what goes to its EFS workspace. Four questions cover the main cases.

**Does the traffic contain protected health information (PHI)?** Then it must not go to a workspace that uses EFS. EFS is not a HIPAA-eligible service, and a Business Associate Agreement (BAA) with Anthropic does not cover it. The rule holds whether the PHI is your own or is sent on behalf of a customer.

**Is the customer ineligible for EFS?** Before serving that customer, create a separate workspace with EFS off and Human Review on. Human Review is an Anthropic team's review of what safety monitoring finds. If that workspace uses models that require 30-day data retention, they need the **Anthropic managed** card, which is the Claude Console's option for storage that Anthropic runs.

**Does the product depend on Claude Managed Agents?** An EFS workspace refuses certain features, and new Managed Agents sessions are among them. If you enable EFS on a workspace that has sessions already, those sessions no longer accept new messages.

**Does the workload use batches?** The answer turns on Legacy Zero Data Retention (ZDR):

- With Legacy ZDR on the organization, new batches are refused in the EFS workspace.
- Without it, batch prompts and responses are stored by Anthropic outside your bucket, even though you attached that bucket to the workspace.